# Filling in a spreadsheet cell: answering a batch that has no screenshot

An application runs `claude-opus-5-6` with the computer use toolset, `computer_toolset_20260801`, and asks it to enter a total into a spreadsheet. The spreadsheet is open in LibreOffice, one of the preinstalled Linux applications in the computing environment alongside Firefox, text editors and file managers.

Claude has no direct link to that desktop. The application receives the tool use requests, translates them into actions, captures the results and returns them.

A batch action is several tool calls in one response, run in order. `claude-opus-5-6` typically closes a batch with `screenshot`, so that it can observe the outcome before choosing its next step. Suppose this batch holds only `left_click` and `type`. Two `OK` acknowledgments would tell Claude nothing about the screen, and it would need another round trip to ask for an image.

The application can avoid that by capturing the screen itself and adding the image as an extra block on the last result:

```json
{
  "role": "user",
  "content": [
    {
      "type": "tool_result",
      "tool_use_id": "toolu_01HqCF3nJ4Vzr8sTkPZ2wxYA",
      "toolset_name": "computer",
      "content": [{ "type": "text", "text": "OK" }]
    },
    {
      "type": "tool_result",
      "tool_use_id": "toolu_01Ppr3sZ3TnE9m6VUu4RyH2K",
      "toolset_name": "computer",
      "content": [
        { "type": "text", "text": "OK" },
        {
          "type": "image",
          "source": {
            "type": "base64",
            "media_type": "image/png",
            "data": "iVBORw0KGgo..."
          }
        }
      ]
    }
  ]
}
```

Claude now receives the current state of the spreadsheet with the results. Both results carry `"toolset_name": "computer"`, because a member result that omits it is rejected. A second way to get an image after every batch is to prompt Claude to end each one with a screenshot.